**`tool_choice`: `tool` compared with `auto`**

In the Claude API, `tool_choice={"type": "auto"}` lets Claude decide whether to call any tool, and `tool_choice={"type": "tool", "name": "print_sentiment_scores"}` guarantees a call to the named one. The Claude Cookbook's tweet sentiment example shows the gap on Claude Haiku 5.5, using a deliberately weak prompt. Under `auto`, the model chatted back about a meal tweet and called `calculator` for a tweet about cats. Under `tool`, it called `print_sentiment_scores` for both. Type `tool` therefore fits applications that need one tool on every request. It is unavailable on Claude Opus 5.5, Claude Sonnet 5.5 and Claude Fable 5.1, which return a 400.